**Mode** goes back to the value you noted once a trial of the beta file checks in Inference hooks (Claude Enterprise) is over and your AI security server's records look right. If you never left your **Mode**, have the server return its real verdicts instead. Wait about a minute after you're enforcing. Then upload, in a chat on claude.ai, one file that your rules deny, see it refused, and check that the server's records show the deny. Avoid a plain text or code file, because it might get no file check.